**Is Claude's bash tool meant purely for software builds, or would it fit ops chores like tidying directories and setting up machines?**

It fits both. The bash tool on the Claude API lets Claude request shell commands that your application runs, and its typical uses fall into four groups:

- **System automation:** running scripts, managing files and automating tasks.
- **Environment setup:** installing packages and configuring environments.
- **Development workflows:** running build commands, tests and development tools.
- **Data processing:** processing files, running analysis scripts and managing datasets.

Tidying directories is system automation, and preparing a machine is environment setup. Because your application keeps one bash session alive, Claude can chain commands across calls, for instance installing a package and then running a script that uses it.